Seven calendar days after a Safety Case's `created_at`, a team that sent Anthropic no valid response finds the case with `status.type` `closed` in the beta Safety Cases API (part of the Compliance API). Had Anthropic received the response, `status.reason.type` would read `responded`. Had Anthropic ended the case earlier in that period, it would read `ended_by_anthropic`. For a case that went unanswered through the deadline, the value is `window_ended`. New close reasons can appear alongside these three.